Anthropic's discernment-nudge skill for Claude draws on three discernment habits from the AI Fluency framework, and its stated goal is to model them, not to lecture about them. The first is checking facts: which specific claims in the answer would be worth verifying, and against what? The second is questioning reasoning: where did the logic take a step the user might want to see justified? The third is noticing missing context: what did the answer have to assume because the user didn't say? The skill has Claude express these habits through short follow-up questions after a qualifying answer.